Mariana, a nurse in Recife, wants to ask an AI assistant about her own money and get answers drawn from her actual records, not general advice about budgeting. Belvo MCP is made for that purpose. It is a connector, meaning an add-on that links Claude to an outside service, and it is listed in the Claude marketplace at claude.com/marketplace/plugins/belvo. Its tagline is "Understand your finances on your own terms." Once Mariana adds Belvo as a connector, Claude can use her own financial information when she asks about her money. The listing puts the offer this way: "Ask Claude about your own financial life and get answers grounded in your real data." To begin, Mariana uses the Add to Claude button on the listing page and then links her first source of data.